An admin at a museum network on Claude Enterprise is tired of asking curators to email every custom instruction folder for a malware glance before uploading it. Forty are already in use, and more arrive weekly.

These folders are custom Skills, and Claude Enterprise organizations can turn on automated security scanning for them in claude.ai and Claude Cowork. In claude.ai, the admin opens **Organization settings**, goes to the **Policy settings** page and turns on **Plugin security scanning**.

Timing limits the coverage. Scanning applies to Skills that members upload or edit in claude.ai or Cowork after the setting is on, so the forty already in the organization are not scanned by enabling it. It also excludes Skills uploaded through the Skills API and organizations with certain data handling configurations, such as CMEK, ZDR or HIPAA readiness. Manual review with the Skill checklist remains necessary.